`cache_control` on a prompt below the model's minimum cacheable length has no caching effect: the Claude API processes the request uncached and returns no error. The response usage shows the outcome. In Python:

```python
print(response.usage.model_dump_json())
```

If `cache_creation_input_tokens` and `cache_read_input_tokens` are both 0, the prompt wasn't cached, likely because it is too short. For a frequently reused prompt that falls slightly short, consider expanding it to the minimum. Cache reads cost much less than uncached input tokens, so the longer version can be cheaper overall.